`Anthropic\Client` is the API client class in the Anthropic SDK for PHP, the library for calling the Claude API from PHP. Its constructor receives the API key through the named argument `apiKey`. The key can be read from the `ANTHROPIC_API_KEY` environment variable:

```php
use Anthropic\Client;

$client = new Client(
  apiKey: getenv('ANTHROPIC_API_KEY') ?: 'my-anthropic-api-key'
);
```

Here the `?:` operator falls back to the placeholder string `'my-anthropic-api-key'` when the variable has no value. Requests are then made through `$client`.